Two engineers at a bicycle-repair booking company disagree about how to hook their own AWS KMS key up to a Claude workspace. One wants to click through it once; the other wants it scripted so it can be repeated.

Claude Platform on AWS allows both for customer-managed encryption keys (CMEK). Keys can be registered and attached in the Claude Console, which suits the one-time job. The external key endpoints are also available, authorized through IAM actions, so a script needs an AWS principal that is permitted those actions.

The key requirements hold either way: a single-region AWS KMS key in the same AWS account and region as the workspace, with a policy granting access to `aws-external-anthropic.amazonaws.com`. Validation happens implicitly at attach time, through an encrypt/decrypt round, with no separate validation step.